**How can I confirm whether Claude made any web fetches on a given request, and how many?**

Check the `usage` field of the Messages API response. It contains a `server_tool_use` object, and `web_fetch_requests` inside it gives the number of web fetches the request made. A request with a single fetch reports usage like this:

```json
"usage": {
  "input_tokens": 25039,
  "output_tokens": 931,
  "server_tool_use": {
    "web_fetch_requests": 1
  }
}
```

Don't confuse this object with the `server_tool_use` content block of the same name. The block sits in the response's `content` array and records one fetch call with its URL, while the object under `usage` holds the count.